The `model` key in a Claude apps gateway policy's `cli` block is needed when `availableModels` holds no alias or built-in ID. In that case `enforceAvailableModels: true` alone may leave Claude Code sessions starting on the built-in default, so `model` is set to one of the listed IDs. This policy uses a custom ID defined in the gateway's `models` block, and its `env` entry makes `opus` and Default resolve to that ID as well:

```yaml
managed:
  policies:
    - match: { groups: [restricted-projects] }
      cli:
        availableModels: [restricted-claude-opus-4-8]
        enforceAvailableModels: true
        model: restricted-claude-opus-4-8
        env:
          ANTHROPIC_DEFAULT_OPUS_MODEL: restricted-claude-opus-4-8
```